**Annotated listing: what each argument tells the Anthropic Python SDK in a federated client**

This listing authenticates to the Claude API with Workload Identity Federation (WIF), in which a JWT from your identity provider is exchanged for a short-lived Anthropic access token.

```python
from anthropic import Anthropic, WorkloadIdentityCredentials, IdentityTokenFile

client = Anthropic(
    credentials=WorkloadIdentityCredentials(
        identity_token_provider=IdentityTokenFile(
            "/var/run/secrets/anthropic.com/token"
        ),
        federation_rule_id="fdrl_...",
        organization_id="00000000-0000-0000-0000-000000000000",
        service_account_id="svac_...",
        workspace_id="wrkspc_...",
    ),
)

message = client.messages.create(
    model="claude-opus-5-6",
    max_tokens=1024,
    messages=[{"role": "user", "content": "Hello, Claude"}],
)
print(next(block.text for block in message.content if block.type == "text"))
```

The `credentials` argument receives a `WorkloadIdentityCredentials` object. Inside it, `identity_token_provider` takes an `IdentityTokenFile` holding the path to the identity token. The `federation_rule_id` value names the rule whose match conditions the JWT must satisfy, and `service_account_id` names the non-human identity that the token will act as. The remaining two arguments identify the organization and the workspace. The `messages.create` call to `claude-opus-5-6` is an ordinary request, and no API key appears in the program.

Explicit credentials are one of two ways to build the client. The other passes no arguments at all, and the SDK then resolves credentials from environment variables or from the active profile according to its credential precedence order.

The listing is for programs that call the Claude API directly. A program that goes through a cloud platform's own endpoint uses that platform's credentials instead of this setup. For example, Claude Models on Google Cloud (Anthropic managed) authenticates with Google Cloud credentials.